**One-liner to say hello to Claude on Bedrock's US endpoint**

*No scripts, no hand-signed cURL. Is there a short command?*

The `ant` CLI does it:

```bash
ANTHROPIC_BEDROCK_REGION=us-west-2 ant messages create \
  --model us.anthropic.claude-opus-5-6 \
  --max-tokens 1024 \
  --message '{role: user, content: "Hello, world"}'
```

The environment variable `ANTHROPIC_BEDROCK_REGION` chooses the AWS region that receives the request. The `us.` prefix in `--model` selects US regional (CRIS) routing on Amazon Bedrock's `bedrock-runtime` endpoint, and `us-west-2` is a region it covers. `--max-tokens` takes the token limit, and `--message` takes the role and content inside single quotes. Some models need an earlier API version, so check that before substituting another model ID. For global routing, write `global.anthropic.claude-opus-5-6` instead.